**Q: Pressing `y` at the `/artifacts` delete prompt in Claude Code does nothing anymore. Which keys work?**

The keys changed in Claude Code 2.1.305, and `y` and `n` no longer answer the delete confirmation in `/artifacts`. The prompt now takes these:

- 1 or Enter keeps the artifact.
- 2 deletes it.
- Esc cancels.

To go through with a deletion, press 2. Enter does not confirm the delete, since it has the same effect as 1 and keeps the artifact. If you opened the confirmation by mistake, Esc cancels it.